The two-prompt pattern for multi-window Claude tasks gives the very first context window instructions of its own. That opening window builds a framework by writing tests and creating setup scripts. The windows after it iterate on a todo-list. One piece of the framework is a script such as `init.sh`, which gracefully starts servers and runs test suites and linters. Having that script in place prevents repeated work whenever Claude continues from a fresh context window.